Two calls in Henrik's autocomplete look almost alike. He is writing a Rust dashboard of project activity for his engineering department's Anthropic organization, and a helper function written for one result type does not accept the other.

The Anthropic Rust SDK has two distinct project analytics methods in its beta namespace, and both take `ProjectListParams`:

- `client.beta().organization().analytics().apps().chat().projects().list(...)` sends `GET /v1/organizations/analytics/apps/chat/projects` and returns `Page<BetaAnalyticsProjectActivity>`.
- `client.beta().organization().analytics().projects().list(...)` sends `GET /v1/organizations/analytics/projects` and returns `Page<BetaAnalyticsSessionProjectActivity>`.

The parameter name does not tell them apart. The chain, the endpoint and the awaited type do. The longer chain, through `apps().chat()`, yields `BetaAnalyticsProjectActivity` items, and the shorter one yields `BetaAnalyticsSessionProjectActivity` items. Henrik writes a separate helper for each item type.